A terminal-style deployment assistant folds command output away, showing a few lines at most. Its Claude Fable 5.1 agent sometimes runs a command just to display a config file, then refers to text the user never saw.

Claude Fable 5.1 might run commands to "show" output unless told the UI hides it. The tool for telling it is a turn-scoped system message, in beta: a `role: "system"` entry in `messages` with `clear_at: "next_user_message"`, which the Claude API clears once a later user message exists. It requires the beta header `mid-conversation-system-clear-at-2026-08-21`.

Each time the app sends back tool output that its UI hides, it follows that output with such a message:

```text
Only you see that command's output — the user's terminal shows at most a few lines of it. If the user needs to read any of it, put it in your reply.
```